A newsroom shut down an old article-tagging bot, and Femi is cleaning up the account it used in the paper's Anthropic organization. He typed `.Delete(` in his Go editor and the build failed.

In the Anthropic Go SDK, the beta service `client.Beta.Organization.ServiceAccounts` lists `Archive` and no `Delete` method. `Archive` archives a service account with POST /v1/organizations/service_accounts/{service_account_id}/archive. It takes the context, the service account ID as a string, and an `anthropic.BetaOrganizationServiceAccountArchiveParams` body:

```go
var body anthropic.BetaOrganizationServiceAccountArchiveParams
account, err := client.Beta.Organization.ServiceAccounts.Archive(ctx, serviceAccountID, body)
```

The result is the `*anthropic.BetaServiceAccount` itself, the same type that `New`, `Get` and `Update` return, so Femi can log it with his existing code. In the snippet, `client` is the SDK client, `ctx` is a `context.Context`, and `serviceAccountID` identifies the bot's service account.